**Loading the messages of a project's latest session**

Showing what was said in the most recent session of a project is a two-step job in the TypeScript Agent SDK: find the session, then read its transcript. Destructure the first result of `listSessions()` with `limit: 1`, and stop if there is no such result. Otherwise hand its `sessionId` to `getSessionMessages()`, here with the project directory and a maximum of 20 messages.

```typescript
import { listSessions, getSessionMessages } from "@anthropic-ai/claude-agent-sdk";

async function latestMessages() {
  const [latest] = await listSessions({ dir: "/path/to/project", limit: 1 });
  if (!latest) return [];
  return await getSessionMessages(latest.sessionId, {
    dir: "/path/to/project",
    limit: 20
  });
}
```